People who are not developers still have a lot to say about which tools they need, and letting them make their imaginations a reality can unlock much potential for businesses. That belief was stated by Amitay Gilboa in an Anthropic customer story. His company had seen a gap: AI models could produce functional code, yet the existing solutions still demanded technical expertise. Gilboa leads that company, Spring.new, as CEO, and its Claude-based platform builds applications from natural language prompts.